After learning that she can halve her token costs by sending Claude requests in bulk, Mei is tempted to move all of her team's prompt tests over, including the quick check that gates every pull request.

The rule is to use the Batch API for requests no one waits on and standard requests where someone does. Batch answers are collected later, usually within the hour, which is too slow for an engineer waiting to merge. In an eval pipeline written with the Python SDK, the calls split this way:

- The full suite, all of the eval cases, goes through `client.messages.batches.create(...)` at half the usual price for input and output tokens.
- The smoke eval, the few cases that run on each pull request, stays on `client.messages.create(...)`, because a merge waits on it.

For Mei, only the pull request check remains a standard request.